**Q: I've used scoring frameworks before. How does Anthropic's synthesize-research skill score opportunities, and is there a formula?**

A: There is a formula for one of the four dimensions. The `synthesize-research` skill in Anthropic's product-management plugin scores opportunities on a simple matrix of impact, evidence strength, strategic alignment and feasibility. Impact is the calculated one:

```
(Users affected) x (Frequency) x (Severity) = impact score
```

Evidence strength asks how confident the team is in the finding. Strategic alignment asks whether the opportunity aligns with company strategy and product vision. Feasibility asks whether the team can realistically address it, taking into account technical feasibility, resource availability and time to impact.